# Migration Walkthrough: Moving a Tool to a Different Gateway Target

A team runs an agent on Claude Managed Agents (beta) on Amazon Bedrock. Its MCP tools come through Amazon Bedrock AgentCore Gateway. One of them, `issue_refund`, lives in an AWS Lambda function, and the team is moving it to an MCP server of its own.

Both backends are targets, the term for whatever sits behind the gateway. The Lambda function is registered as a target named `billing`. The MCP server gets the target name `payments`.

The gateway builds each tool name as `<target>___<tool>`, with three underscores between the parts, so the move changes the name:

| | Target | Gateway tool name |
| --- | --- | --- |
| Before | `billing` | `billing___issue_refund` |
| After | `payments` | `payments___issue_refund` |

The agent's MCP toolset uses the `auto` policy, under which a call can run without approval, wait for it, or be denied. An entry in `configs` (C# and Go: `Configs`) named `billing___issue_refund` sets `{"type": "always_ask"}` so that refunds wait for a person.

An entry for an MCP tool applies only when it carries the tool's exact name. After the move, the old entry matches nothing, and under `auto` a refund can run without approval. The same exposure exists under `always_allow`. Had the entry disabled the tool, the tool could now be enabled.

The team therefore adds two steps to the migration. It fetches the gateway's tool list and copies `payments___issue_refund` from it into the entry. It also schedules the same comparison of entry names against the tool list for every later change to the gateway's targets or tools.